**Q: I'd like to throttle my client before Claude's fast mode starts rejecting requests. How can I see how much allowance is left?**

Read the response headers. Fast mode, the higher-output-speed option, has a dedicated rate limit, and six headers report where you stand:

| Header | Meaning |
| --- | --- |
| `anthropic-fast-input-tokens-limit` | Per-minute maximum of fast mode input tokens |
| `anthropic-fast-input-tokens-remaining` | Fast mode input tokens left |
| `anthropic-fast-input-tokens-reset` | When the input token limit resets |
| `anthropic-fast-output-tokens-limit` | Per-minute maximum of fast mode output tokens |
| `anthropic-fast-output-tokens-remaining` | Fast mode output tokens left |
| `anthropic-fast-output-tokens-reset` | When the output token limit resets |

Input and output are reported separately, so watch both `-remaining` values. To look the limits up without code, open the Rate limits page in the Claude Console at https://platform.claude.com/spending/rate-limits.